When you dictate in Claude Code by holding the dictation key, you can have the prompt sent as you let go of the key. The switch for this is `autoSubmit`, a Boolean that sits beside `enabled` and `mode` in the `voice` object. Hold mode is the only mode it affects. In tap mode, where a first tap starts recording and a second tap sends, `autoSubmit` doesn't apply.